**Kustomize user here. Why would MCP tunnel setup never run for my install, even with a valid setup token?**

Check your certificate option. On a Claude Enterprise MCP tunnel, setup doesn't run when that option is your own server certificate. Installs made with `kubectl apply`, a category that includes Kustomize, require exactly that option, so setup doesn't run for them.

The rule follows the certificate option rather than the tool: any install that uses its own server certificate has no setup run to repeat. For other repairs, `kubectl apply` users follow the Helm instructions wherever their tool has none of its own. A research preview tunnel, which you can spot by a **Beta** badge, a **Beta token**, or a missing **Connect tokens** section, follows these instructions only on release 3.0.0 or later.